Before asking Claude Code for a review, a DevOps consultant always hunts through her project folder for stray duplicates. Her file manager and browser leave behind things like a second copy of an SSH key or a cluster config downloaded twice, and she moves them out by hand.

The review command she uses, `/ultrareview`, uploads files, and key files stay on the machine. Claude Code 2.1.280 (September 22, 2026) improved those uploads so that renamed copies of key files also stay on your machine. The two examples given were `id_rsa copy` and `kubeconfig (1).yaml`, which are the kind of duplicates she has been clearing.

To rely on this, she should confirm with `claude --version` that she is on 2.1.280 or later before running `/ultrareview`.